**Lecture notes: Claude's Slack behavior as declared state**

*Terms.* Terraform manages systems from configuration files. Claude Tag holds the settings that govern Claude in Slack. Anthropic's Terraform provider joins the two with resources whose names begin with `anthropic_beta_claude_tag_`. Each one calls the Claude Tag API on your behalf. That API is in beta (header `experimental-claude-tag-2026-10-21`), and only Claude Enterprise organizations have access to it.

*Two levels of resource.*

- `anthropic_beta_claude_tag_slack_channel` can set a channel up in Claude Tag and then manage its settings.
- `anthropic_beta_claude_tag_slack_workspace` manages the settings of a workspace that is already set up, for instance one that an organization owner connected.

*What "complete" means.* A resource states all the settings of its one channel or workspace, so silence about a setting has an effect. Terraform clears the omitted setting, and an inherited value applies in its place. Suppose a channel has a stored `enabled` value and its resource doesn't mention `enabled`. After the apply, the stored value is gone and the channel takes an inherited one, such as the workspace's. Remember the exception: omitting a channel's reply mode leaves it uncleared.

*Consequence for existing setups.* On a channel or workspace that is already set up, the very first apply clears stored settings absent from `settings`, and they can't be restored.

*Who benefits.* The approach suits a team whose other configuration already lives in Terraform and that wants to read a plan before Claude's settings change in Slack. Those changes then pass through the review used for infrastructure. A team with its own pipeline should sync settings from version control with the Claude Tag API instead.